**Q: Our VPC denies all egress by default. Which components of the MCP tunnel stack need exceptions, and to where?**

An MCP tunnel on Claude Platform (research preview) needs three outbound paths, one per component:

- The setup component contacts `api.anthropic.com` over 443 TCP. This path serves provisioning and also token rotation.
- cloudflared, Cloudflare's tunnel connector, dials the tunnel edge on port 7844 at runtime, using both TCP and UDP. The edge ranges are `198.41.192.0/19` and `2606:4700:a0::/44`.
- The proxy, Anthropic's routing component, connects at runtime to your upstream MCP servers on whichever ports and protocols you configured for them.

When you write the port 7844 exception, include UDP alongside TCP and list both address ranges.